**How idea-generation presents an idea**

The idea-generation skill in anthropics/financial-services tells Claude to present every idea that passes a screen under the heading `[Company Name] — [Long/Short] — [One-Line Thesis]`. A table follows, comparing market cap, EV/EBITDA (NTM, next twelve months), P/E (NTM), revenue growth, EBITDA margin and FCF (free cash flow) yield against peers. Then come a 3-5 bullet thesis on why the stock is mispriced, what the market is missing and the catalyst to realize value; key risks that would make it wrong; and suggested next steps such as a full model, deep-dive diligence or an expert call.